Stopping a work item is already covered once it reaches `handle_item()`: that method force-stops the item on its own. A self-hosted Claude Managed Agents drain loop that pairs the work poller with this handler therefore has no use for the poller's automatic stop signal and disables it. Go code writes `AutoStop: param.NewOpt(false)` in `environments.WorkPollerOptions`, TypeScript code includes `autoStop: false` in the poller's options object, and Python code passes `auto_stop=False` to `client.beta.environments.work.poller(...)`.